**Max file size and file count for one Claude chat?**

Each file you upload to a Claude chat can be as large as 500MB, and one chat accepts up to 20 files. There is an exception for Enterprise users: if your Enterprise organization checks file uploads, your per-file limit may be 30MB or lower instead of 500MB. So a 100MB file fits under the standard chat limit but may be too big in an Enterprise organization that checks uploads. These figures apply to chat uploads, and files added to a project follow separate limits.